# `basic` Compared with `full` in `anthropic_beta_bedrock_memories`

The `anthropic_beta_bedrock_memories` data source in the Anthropic Terraform provider lists memories from a memory store, and its `view` argument decides whether each memory's text comes back with it. Two values are accepted.

| | `view = "basic"` | `view = "full"` |
|---|---|---|
| Is it the default? | Yes | No |
| `content` | `null` | The memory's UTF-8 text |
| `content_size_bytes` | Set | Set |
| `content_sha256` | Populated | Populated |

**What changes.** Under `basic`, the `content` field of each memory is `null`. Choosing `full` fills it in, with the condition that a page then holds at most 20 items. The text of one memory can be up to 100 kB, which is 102,400 bytes.

**What stays the same.** Size and hash do not depend on the view. `content_size_bytes` reports the size of the content in UTF-8 bytes, and `content_sha256` holds a 64-character lowercase hex SHA-256 digest of those bytes. Since the server does not normalize the content, a client can hash its own copy and get the same value, which serves for staleness checks and as a `content_sha256` precondition on update. A `basic` listing is therefore enough for comparing hashes or sizes.

**Page size and total count.** The 20-item figure limits a page. The total is governed by a separate argument, `max_items`, the maximum number of items to fetch, and all items are fetched when it is 0 or unset.

```hcl
data "anthropic_beta_bedrock_memories" "with_text" {
  memory_store_id = "memstore_..."
  view            = "full"
  max_items       = 50
}
```